**I start Claude Code with `--worktree`, and my `.claude/settings.json` isn't committed to git. Will I be told if its hooks aren't running?**

You will, at start-up. Claude Code 2.1.361, dated January 6, 2027, added a start-up warning that appears when a `--worktree` session can't run the hooks of a `.claude/settings.json` that is git-ignored or untracked. Both states count: a file that git is set to ignore and a file that was never added to git. Your uncommitted file matches that description, so read the messages shown as the session opens. If the warning appears, the hooks defined in that file can't run in that `--worktree` session, and you shouldn't count on them while you work there.